Automatic PSR-18 discovery is how the Anthropic PHP SDK obtains its HTTP client: it uses the PSR-18 standard for HTTP and finds any installed client that implements it. Not every such client suits streaming from the Claude API, which requires the response body to be returned incrementally. Guzzle is the recommended choice for that reason, since the SDK configures it for streaming automatically whenever Guzzle is the client it discovered.